**The `messages` list sent to Claude Opus 5.5**

`messages`, in the Claude Cookbook recipe "Using Haiku as a sub-agent" (published March 13, 2024), is the Python list passed to Claude Opus 5.5 for the final answer. It contains one user message, whose `content` holds one text block. `QUESTION` is the user's question, and `extracted_info` is the combined output of the Claude Haiku 5.5 sub-agents.

```python
messages = [
    {
        "role": "user",
        "content": [
            {
                "type": "text",
                "text": f"Based on the following extracted information from Apple's earnings releases, please provide a response to the question: {QUESTION}\n\nAlso, please generate Python code using the matplotlib library to accompany your response. Enclose the code within <code> tags.\n\nExtracted Information:\n{extracted_info}",
            }
        ],
    }
]
```